Sofía builds internal dashboards for a support center and wants a screen where supervisors can view, create, edit and remove the phone system's alerts.

In the Zoom Phone API this is the Alerts tag, which has 5 operations according to the Phone reference in the Zoom plugin, a partner-built Claude plugin in anthropics/knowledge-work-plugins. Two work on the collection and three on a single setting identified by `alertSettingId`:

```
GET    /phone/alert_settings
POST   /phone/alert_settings
GET    /phone/alert_settings/{alertSettingId}
PATCH  /phone/alert_settings/{alertSettingId}
DELETE /phone/alert_settings/{alertSettingId}
```

Her list view uses the first GET, which lists alert settings with a paging query (`ListAlertSettingsWithPagingQuery`). The create form uses POST (`AddAnAlertSetting`). The detail screen reads with `GetAlertSettingDetails`, saves edits with `UpdateAnAlertSetting` and removes a setting with `DeleteAnAlertSetting`.